A follow-up `user.message` event can serve as a fallback for retrieving outputs from a Claude Managed Agents (beta) session. It applies when the Files API `scope_id` filter is unavailable, because the SDK is older or the endpoint returns an error. The message asks the agent to `read` each file under `/mnt/session/outputs/` and return the contents, which stream back as `agent.message` text. The method handles text files only and costs output tokens, so it is for getting unblocked and not the primary path.